An earlier rejection can explain why a Model Context Protocol (MCP) server listed in a project's `.mcp.json` file isn't showing up in Claude Code. If you declined the server when Claude Code asked for approval, the project's approval choices need to be reset. After the reset and a restart of Claude Code, the approval prompt comes back and you can accept the server. The command that performs the reset is `claude mcp reset-project-choices`.